**Q: We track Commerce's BIS and HHS OCR. How does reg-feed-watcher's catalog suggest getting their updates?**

Neither has a dedicated feed in the source catalog for the reg-feed-watcher skill, part of Anthropic's claude-for-legal regulatory-legal plugin. The BIS news page at `https://www.bis.gov/news-updates` is HTML only, so the catalog says to use the Federal Register API for BIS rule-level events. That API is an open JSON feed at `https://www.federalregister.gov/api/v1/documents.json` covering federal rules, proposed rules and notices. HHS OCR, whose newsroom is at `https://www.hhs.gov/ocr/newsroom/`, is included in the HHS-wide RSS but has no OCR-specific feed. The catalog's URLs were verified as of May 2026.